**Q: Do playground experiments and our Claude Managed Agents prototype get separate allowances from the plan's API credits? I'm worried the prototype will eat everything.**

There are no separate allowances. In the Claude Console organization linked to a Max, Ultra, or Team plan, all usage of the covered products draws from one shared balance. Those products are the Claude API, Claude Managed Agents, the Claude Agent SDK, and the playground, so heavy use in one leaves less for the others.

To put a ceiling on the prototype, give that project its own workspace in the organization and set that workspace's spend limit. The limit caps how much the project can spend.